`oauth_anthropic_creds` is the Claude connector authentication type for Anthropic-held client credentials. The developer of a remote MCP server creates an OAuth client for Claude in their own authorization server, then enters its client ID and secret in the developer portal. Anthropic uses the credentials only for token exchange on behalf of consenting users. Users still pass through the developer's standard OAuth consent screen when they connect.